**HTTPXClientInstrumentor traces everything except Anthropic traffic**

*OpenTelemetry's `HTTPXClientInstrumentor` picks up our other outbound calls, but nothing from the Anthropic Python SDK. What am I missing?*

The instrumentor patches `httpx`, while the SDK sends requests with `httpx2`, an API-compatible fork. Tools that patch `httpx` itself don't see the SDK's requests by default. Sentry's `httpx` integration, `respx` and `pytest-httpx` share this blind spot.

Make one call at startup, before anything imports `httpx`:

```python
import httpx2

httpx2.alias_httpx()
```

From then on, `import httpx` resolves to `httpx2` for the whole process, so the change reaches beyond the Claude calls. Under `pytest`, `conftest.py` is too late for `respx` and `pytest-httpx`. Put the call in your own module and load it first with `python -m pytest -p <module>`.